**Q: Is there an Anthropic example of running managed-agent sessions on Vercel instead of Docker on my own box?**

Yes. Anthropic's claude-quickstarts repository on GitHub has a set of self-hosted sandbox demos, which run managed-agent sessions on infrastructure you control, and one variant targets Vercel. It lives at `managed-agents/self-hosted-sandboxes/vercel/`. Each session runs in its own Vercel Sandbox, one Sandbox per session. What starts the work is a webhook from Anthropic, delivered to a Vercel Function. The Docker baseline in the same folder instead has a host running `ant beta:worker poll`. In both variants, the self-hosted environment acts as a work queue rather than a sandbox template, and sessions are claimed from that queue.